# Design note: what "Skip all approvals" removes and what it leaves

**Context.** Claude in Chrome is part of the paid plans (Pro, Max, Ultra, Team, and Enterprise) and works in the Chrome side panel, Claude Cowork, and Claude Code. Its permission modes control what Claude can access and do. This note covers "Skip all approvals," or Skip, which was formerly labeled "Act without asking."

**What Skip removes.** Two things go away. Claude stops pausing to ask the user, and no automatic check examines its actions. For that reason Skip is meant only for tasks in which the user completely trusts every action, connector, file, and app involved.

**The exception for connector tools.** A connector tool that the user has set to "Always ask" keeps that behavior. Claude is built to ask before each use of such a tool, in Skip as well. This has a consequence for scheduled work: a scheduled task may finish without that tool. Anyone scheduling a task that relies on an "Always ask" tool should plan for that outcome.

**What no mode changes.** Some actions are blocked regardless of permission mode, so selecting Skip does not make them available.

**Contrast with the most cautious setup.** "Manually approve" mode in the Cowork side panel, the side panel version that runs as a Claude Cowork session, asks before each action. There Claude still checks with the user before sensitive actions such as downloading a file or entering sensitive information into a page. A task that includes a file, app, or connector the user does not fully trust fails the condition for Skip and belongs in another mode.